Harvest season at a farming cooperative brings in agronomists of two kinds: returning staff who are already in its Claude Enterprise organization, and newcomers known only by an email address. All of them should end up on the field team.

The Admin API route depends on whether the person has joined. Returning staff go into the group by `user_id`. Newcomers get the group through `rbac_group_ids` on their invite, assigned when they accept. In Python:

```python
client = anthropic.Anthropic()
field_team = "rbac_group_01UvWxYzAbCdEfGhIjKlMn"

client.beta.organization.rbac_groups.members.add(
    field_team, user_id="user_01AbCdEfGhIjKlMnOpQrSt"
)

client.organization.invites.create(
    email="newhire@example.com", role="managed", rbac_group_ids=[field_team]
)
```

Adding a member needs `write:rbac_groups`. Creating an invite needs `write:members`, and a non-empty `rbac_group_ids` requires `write:rbac_groups` on the key as well, as does `role="managed"`. Organizations whose identity provider provisions users automatically (JIT or SCIM) cannot create invites through the API.